Legacy ZDR (legacy zero data retention) affects iOS and macOS apps that use App Attest with the Claude API. If the organization has it, the app's requests to Covered Models, which require 30-day retention and include Claude Opus 5.6 and Claude Fable 5.2, return a 400 error. This occurs even if the organization's Developer API keys can call those models with Legacy ZDR. Enabling 30-day retention for the app's workspace allows the requests, and that setting also covers the workspace's Developer API key requests.